**Where Anthropic says enterprise search is most valuable**

Claude's enterprise search, which searches across a company's connected data sources, is "particularly valuable" for three kinds of work, according to Anthropic's announcement of October 16, 2025. The first is onboarding new team members. The second is answering strategic questions, with analysis of patterns in customer feedback as Anthropic's example. The third is quickly identifying the right internal experts to consult on any topic.